**Our org is on the older zero data retention arrangement. Does that block a switch from `claude-opus-5-5` to `claude-fable-5-2`?**

It does until you deal with it, so make it step one, ahead of any code change. Claude Fable 5.2 requires 30-day data retention. It isn't available under legacy zero data retention (Legacy ZDR) unless Anthropic expressly authorizes it.

You have two routes: enable 30-day retention for the workspace, or confirm eligibility with your Anthropic account team. If you skip this and your organization or workspace stays on Legacy ZDR, every Claude API request to Claude Fable 5.2 returns a 400 `invalid_request_error`. Once retention is settled, update the model ID from `claude-opus-5-5` to `claude-fable-5-2` and continue with the rest of the migration.